`id`, `model`, `usage` and three stop fields accompany `content` in a Claude Messages API response. The Claude Platform quickstart's sample for `claude-opus-5-6` shows these values, with `content`, `type` and `role` left out here:

```json
{
  "model": "claude-opus-5-6",
  "id": "msg_013mHbppMPd2PrVJzGMZPt2D",
  "stop_reason": "end_turn",
  "stop_sequence": null,
  "stop_details": null,
  "usage": { "input_tokens": 21, "output_tokens": 305 }
}
```

Of the three stop fields, only `stop_reason` has a non-null value in this sample.